**Exercises: will this request get the Claude Tag credential?**

A credential was added to a Bundle through the Claude Tag API, a beta for Claude Enterprise organizations only. It has `allowed_hosts` of `["*.example.com"]` and `path_prefixes` of `["/v1/data/"]`. A request from Claude gets the credential only when host and path both match and the request uses HTTPS on port 443.

1. *`GET https://eu.api.example.com/v1/data/rows`.* Yes. A `*.` entry reaches subdomains at any depth.
2. *`GET https://example.com/v1/data/rows`.* No. The wildcard leaves out `example.com` itself. A plain entry such as `api.example.com` would match just that one host.
3. *`DELETE https://api.example.com/v1/data/rows`.* Yes, since every method qualifies. A prefix is no substitute for the service's permissions, so restrict the secret at the service as well.
4. *`GET https://api.example.com/v1/data`.* No. The trailing slash excludes the bare path. Written as `/v1/data`, the prefix would match it, along with `/v1/data-2`.
5. *`GET https://api.example.com:8443/v1/data/rows`.* No, the port is wrong.
6. *Request 1 again, made by Claude's fetch tool in an environment that Anthropic hosts.* No. Credentials skip requests that domain entries don't cover, which there include fetch tool requests and requests to GitHub, although the API accepts those hosts.

**Bonus: which edits would the API refuse?** All of these:

- Hosts given as an IP address, a dotless name, `*` alone, or with a scheme or port
- Wildcards spanning unrelated owners, such as `*.com` or `*.github.io`
- A host no credential can reach, such as one of Anthropic's
- A host or wildcard that overlaps a port 443 block entry in any of your Bundles, even one limited to some methods or paths
- A prefix of `/` alone, or one without a leading `/`

To match every path, send an empty `path_prefixes` list or JSON `null`, which is stored as an empty list.